# Chat permissions in Zoom webinars

Chat permissions in Zoom webinars differ, and an app that embeds a webinar with the Zoom Meeting SDK can read the current setting. The description here follows the Meeting SDK webinars reference of the Zoom plugin, a partner-built Claude plugin in `anthropics/knowledge-work-plugins`. A webinar has three roles: host, panelist and attendee.

## Reading the privilege

The SDK `client` object hands out a chat client, and the chat client reports the chat privilege as a number.

```javascript
const chatClient = client.getChatClient();
const privilege = chatClient.getPrivilege();
```

| Value | Chat privilege |
|---|---|
| 1 | No one |
| 2 | Host and panelists only |
| 3 | Everyone publicly |
| 4 | Everyone publicly and privately |

## Sending messages

Two methods send chat. An attendee reaches all panelists with `send`. The `sendToAll` method addresses everyone, and it applies only if that is allowed.

```javascript
// Send to panelists (attendee)
await chatClient.send('Question about pricing', /* to all panelists */);

// Send to everyone (if allowed)
await chatClient.sendToAll('Hello everyone!');
```

## Following changes

Permissions can change, and the Web SDK announces this with the `webinar-allow-attendee-chat` event. A neighboring webinar event, `webinar-attendee-status`, tracks the size of the audience: it fires when the attendee count is updated and delivers the number as `payload.attendeeCount`.

```javascript
client.on('webinar-allow-attendee-chat', (payload) => {
  // Chat permissions changed
});

client.on('webinar-attendee-status', (payload) => {
  // Attendee count updated
  console.log('Attendees:', payload.attendeeCount);
});
```